**Q: Setting up observability for a new PHP app that calls Claude. What does the SDK give me out of the box, and what's my part?**

The Anthropic PHP SDK supports OpenTelemetry tracing. It emits one span, the record of a single operation in a trace, for each request that it sends.

Your part is the precondition: the application has to register an OpenTelemetry tracer provider. The SDK's spans depend on that registration, so set up the provider in your app first. With it in place, calls such as `$client->messages->create(...)` produce spans without hand-written tracing code around them. Getting those spans into your observability platform is a further setup step, which Anthropic's guide "Set up OpenTelemetry with the Anthropic SDK" covers.